The minimum Claude Code version check was added to the Claude Agent SDK for Python in version 0.1.1. It validated that Claude Code 2.0.0 or later was installed and displayed a warning when it detected an older version, which helped prevent compatibility issues. In the same release, the `PermissionResult` types were updated to align with the latest control protocol for better type safety and compatibility.